# Glossary: core terms in Claude Managed Agents (TypeScript)

The entries below use the `@anthropic-ai/sdk` package, where Managed Agents methods sit under the `client.beta` namespace.

**Agent.** A reusable, versioned object that holds the `model`, `system` and `tools` configuration. A minimal `client.beta.agents.create` call supplies `name`, `model` (such as `"claude-opus-5-6"`) and `tools`. The result carries two identifiers, `agent.id` and `agent.version`.

**Agent reference.** The value given to the `agent` field of `client.beta.sessions.create`. It can be the ID alone, `agent: agent.id`, or an object that states the version too, `agent: { type: "agent", id: agent.id, version: agent.version }`.

**`agent_with_overrides`.** A third form of the agent reference. It swaps in a different `model`, `system` or `tools` value, and the change lasts for that single session.

**Environment.** The object returned by `client.beta.environments.create`, which accepts a `name` and a `config`. Environment IDs start with `env_`. The `config` for a cloud environment whose networking is limited reads:

```typescript
config: {
  type: "cloud",
  networking: { type: "limited", allow_package_managers: true, allow_mcp_servers: true },
},
```

**Session.** What `client.beta.sessions.create` returns when given an existing agent and an environment ID.

**Control plane.** The work of creating and updating agents and environments. In the recommended arrangement this belongs to the `ant` CLI.

**Data plane.** The work of running sessions with an agent ID stored earlier. The recommended arrangement assigns this part to application code, which references agents that the control plane has already produced.